At month-end close, profit and loss (P&L) and balance-sheet lines that exceed a threshold can each be given a written explanation, known as flux commentary. It sets the current period against both the prior period and the budget, and draws on underlying activity to identify the driver. The Fund Admin plugin, listed in the Claude plugin marketplace, writes it with the variance-commentary skill.